After moving her whole company onto one tightly restricted Claude Code cloud setup, Hana assumed every piece of cloud work would now run under its rules. Before she tells her director so, she wants to know whether anything sits outside it.

Some things do. Turning off personal environments, which an Owner on a Team or Enterprise plan does with the **Allow members to create personal environments** toggle, keeps new sessions, cloud scheduled task runs, and project threads from starting in an environment that belongs to one person. It doesn't force everything into the shared environments that an Owner provides to members.

Three cases can still run in built-in environments that Anthropic manages: Code Review, Cowork, and projects that have no environment selected. Hana's report should list those three as exceptions to the shared configuration.